Compliance Access Keys and Admin API keys are the two key types for calling Anthropic's Compliance API once it is enabled for your organization. A Compliance Access Key carries scoped permissions. Either type, passed in the `x-api-key` header, can retrieve, filter, and paginate the shared Activity Feed if it has the `read:compliance_activities` scope. Organizations on Claude Platform on AWS or on Claude Models on Google Cloud (Anthropic managed) do not create these keys and use their platform's credentials instead.